An engineering lead doubts that rewording one sentence of a prompt deserves her team's time. A colleague has proposed changing only the opening line of their Claude prompt, and she asks whether such a small edit has ever shown a measurable effect.

The Claude Academy course on Claude with Google Cloud's Vertex AI offers a measured case. A prompt that opened with "What should this person eat?" was changed to open with "Generate a one-day meal plan for an athlete that meets their dietary restrictions." In that example, the evaluation score rose from 2.32 to 3.92, and the gain came from restructuring the opening line alone.

The technique is to make the first line clear and direct: an instruction in simple language that begins with an action verb. The scores describe that meal plan example.